**Sandboxed Bash commands lost their special treatment in auto mode**

Running inside the sandbox no longer exempted a Bash command from auto mode's checks once Claude Code 2.1.345 came out on December 10, 2026. A user with an ask rule on the whole `Bash` tool was now asked about sandboxed commands as well as the rest. The setting that had approved such commands, and that no longer did so in auto mode, is `sandbox.autoAllowBashIfSandboxed`.